Marking a user as unlinked on HTTP success alone is a mistake for apps that offer signing in with Claude (beta). The endpoint `https://auth.claude.com/v1/oauth/revoke` can succeed while ending nothing, perhaps because the sign-in connection (the lasting account link) was already over or because the token falls outside the sign-in revocation rules. A link that might remain active can still be ended in the Claude Console, or by the user on claude.ai. Proof of an unlink is an ID such as `ocon_01HV9Z` in `revoked_connection_ids`; this response has none:

```json
{
  "revoked_connection_ids": []
}
```